**Worked Example: Moving a Claude Pro User to a New Email Address**

Dana has a Claude Pro plan and wants to use Claude under a different email address. Her account's address can't be changed, so she will use a new account and retire the old one in three steps: cancel the paid plan, get her phone number unlinked, and delete the old account. A Max subscriber would follow the same sequence.

**Step 1: cancel.** Her next billing date is the 20th of the month. To avoid being charged for another period, she has to cancel at least 24 hours before that date, and she does it on the 15th. After logging in, she clicks her initials in the bottom left corner, opens Settings > Billing, locates the Cancellation section and clicks "Cancel."

**Step 2: unlink.** Dana plans to verify the new Claude account with the same phone number. She contacts the Support team, puts the old account's email address in cc, and asks them to unlink the number from the old account.

**Step 3: delete.** With the subscription cancelled and the number unlinked, she exports her Claude data because she wants to keep it. She then opens Settings > Account, clicks "Delete Account" and follows the prompts. The deletion is permanent, and she no longer has access to the chats saved in that account.